**Issuer and scope values for a gateway**

Lucas builds internal tools at a media company. He wants producers to reach the company gateway from Claude in Word with their Office work accounts, and he needs the exact values to configure.

Microsoft sign-in for Claude for Microsoft 365, managed from the Enterprise Admin Console, does this when the Connection page uses Microsoft Entra ID. It works only in Microsoft's commercial cloud. The gateway's issuer must be:

```text
https://login.microsoftonline.com/<tenant ID>/v2.0
```

A gateway that takes an access token also needs a scope for its own API. The scope must name the API in one of two ways: by a URI, or by the client ID of the Entra app on the Connection page. These are examples of each:

```text
api://example.com/.default
<client ID>/.default
```